**Placement of `cache_control` with computer use**

For Claude's computer use toolset, `cache_control` belongs on the `computer_toolset_20260801` entry only. There it marks a prompt caching breakpoint at the toolset definition:

```json
{
  "type": "computer_toolset_20260801",
  "cache_control": { "type": "ephemeral" }
}
```

Breakpoints in the conversation follow a separate rule for batch actions, which are several computer use calls made in one turn. A breakpoint on any `tool_use` or `tool_result` block of such a batch takes effect at the end of the batch, whichever block carries it.